**`members_bulk_seat_tier_assignment`**

The update type `members_bulk_seat_tier_assignment` means that all members of the organization were assigned one seat tier. It appears in the `updates` array of a `claude_organization_settings_updated` activity in the Compliance API feed (`GET /v1/compliance/activities`). `current_value` is a string naming the tier every member was assigned to, and `member_count` is the number of members whose seat tier was changed. `previous_value` is not populated, since members may have held differing seat tiers before the bulk assignment. All three fields are optional and nullable.